A change to the OAuth app that starts a review has a side effect in sign-up from your connector, the beta feature that offers **Continue with Claude** to people who add your connector. The app here is the one that your live server uses. Such a change cancels an open connector review request, and the connectors in that request return to **Test link only** or **Not approved**. Request the review again after the app's review ends.